**How do updates for Claude Desktop's desktop extensions get to users?**

They come through the extension marketplace. Desktop extensions are the installable packages that run Model Context Protocol (MCP) servers locally for Claude Desktop, and their updates are distributed directly through that marketplace.

This fits the rest of the low-overhead deployment model. An extension installs with one click through Claude Desktop, a built-in Node.js runtime is included so there are no dependencies to manage, and no cloud infrastructure has to be provisioned. The extension marketplace covers the remaining piece, which is delivering newer versions of an extension after its first installation.